A language-learning company runs a watchdog that flags any flashcard-generation job that goes quiet. It keeps raising false alarms while finished decks are being checked. A product manager also asks to see the checker's thinking live.

These jobs are outcomes in Claude Managed Agents (beta, header `managed-agents-2026-04-01`), in which a grader scores the deck against a rubric. While the grader runs, the session event stream carries a heartbeat:

```json
{
  "type": "span.outcome_evaluation_ongoing",
  "id": "sevt_01ghi...",
  "outcome_id": "outc_01a...",
  "iteration": 0,
  "processed_at": "2026-03-25T14:02:10Z"
}
```

Counting this event as activity fixes the watchdog. The manager's request cannot be met with it: the grader's internal reasoning is opaque, and the heartbeat shows only that grading is under way. The grader's feedback arrives later, in the `explanation` field of `span.outcome_evaluation_end`.